**Version and beta values for streaming a Bedrock session thread**

The values `2026-10-21` and `managed-agents-2026-04-01` appear in Anthropic's example call that streams a thread's events with Claude Managed Agents (beta) on Amazon Bedrock. The first is sent in the `anthropic-version` header, whose type is string. The second is sent in the `anthropic-beta` header, whose type is an array of `AnthropicBeta`. The Stream Session Thread Events endpoint lists both headers as optional.

```
anthropic-version: 2026-10-21
anthropic-beta: managed-agents-2026-04-01
```